**Q: Our shared networking module builds `httpx` clients, transports and limits for every service. Can I reuse those objects with the current Anthropic Python SDK?**

Not with version 1.0 or later. Since 1.0, the `anthropic` package for the Claude API is built on `httpx2`, a different HTTP library from `httpx`. Objects from the `httpx` package, including `httpx.Client`, `httpx.Timeout`, transports and limits, are rejected or fail at request time, so the problem may appear only once a request is sent. In code that imports the HTTP library directly for use with the SDK, write:

```python
import httpx2 as httpx
```

The alias keeps the familiar `httpx` name in your code, while the objects it creates come from `httpx2`.